# Worked example: finding stalled sessions on a Claude Code self-hosted runner

An operator runs Claude Code cloud sessions on a runner in a self-hosted environment (public beta, Team and Enterprise plans). Several sessions appear to be doing nothing, so she opens the runner's Prometheus metrics.

She begins with `claude_code_self_hosted_runner_session_idle_seconds{session_id,client_platform}`, a gauge with one series per session that gives the seconds since the session went idle. One `session_id` has a very high value. This gauge is the one to use for terminating sessions stuck on an unanswered permission prompt.

Her runner has Claude Code v2.1.341 or later, so two release series are available. `claude_code_self_hosted_runner_release_calls_total{outcome}` counts the runner's calls to release a session as `released`, `declined`, or `failed`, and `declined` has been rising. `claude_code_self_hosted_runner_session_release_refused_seconds{session_id,client_platform}` has a series for the same session. That series applies to a session waiting at a permission prompt and measures the seconds since the runner's first declined or failed release call.

Next she sees `claude_code_self_hosted_runner_initializing_sessions` at 2, meaning two sessions are between assignment and the child process's init event. `claude_code_self_hosted_runner_ready_idle_sessions` is also 2. That series, which needs v2.1.337 or later on runner and child, counts the initializing sessions that have loaded with nothing to run, such as a paused session that a user opens without sending a message. Both sessions have therefore loaded.

Last, she checks whether failing hooks blocked tool calls:

```promql
claude_code_self_hosted_runner_hook_no_verdict_total{call_refused="true"}
```

The counter (v2.1.345 or later on runner and child) records `PreToolUse` hook runs that failed without deciding a call. Its `reason` label names the cause, such as `timed_out`, and `tier="managed"` marks hooks from managed settings.